"Further reads" is an optional block in the `/pre-meeting` template of Anthropic's Claude for Financial Advisors plugin. It is added by revision only if the advisor asks for it and is otherwise omitted entirely. Its four lines cover thematic or factor exposure, concentration and flagged issues, peer or model comparison, and wealth projection. The wealth projection shows the platform's percentile bands, nominal and real, as a hypothetical range simulated from forward assumptions. It is not a forecast or a plan result.